A market analyst at a small furniture importer wants her AI agent to do more on the web than answer from memory. She needs it to look things up, read supplier pages, fill in quote forms and occasionally be driven from code, and she would rather install one thing than four.

TinyFish, a plugin listed in the Claude marketplace, is aimed at this spread of work. Its listing calls it "the complete web toolkit for your agent" and names four abilities. According to the listing, it searches the web and returns answers in milliseconds, fetches any URL and returns clean markdown, sends a browser agent to navigate sites, fill forms and extract structured data, and spins up a headless browser, one without a visible window, for full programmatic control. She can install it with the listing's "Add to Claude" link.